The judge's reply at the end of a plan step in `/math-proof:siege`, a skill of Anthropic's math-proof plugin, follows a rewrite of `DIR/notes.md` in the run directory. It is under 150 words and says whether the judge concluded, how many query files and attempt queries it wrote, and the target in one sentence. If the goal was replaced, raised or come back to, one more sentence, outside the 150 words, begins "Goal change:". It gives which change, the old and new goal, and any proved result with its ledger entry number and count of certifying verify queries. A raise also names the proof's answer files by full path.